**The eight specifications behind MCP authorization**

Model Context Protocol (MCP) authorization, as described for the 2026-07-28 protocol, builds on eight existing specifications:

- OAuth 2.1: the core authorization framework
- RFC 9728: Protected Resource Metadata
- RFC 8414: Authorization Server Metadata
- OpenID Connect Discovery 1.0: the alternative to RFC 8414
- RFC 8707: Resource Indicators
- RFC 9207: Authorization Server Issuer Identification
- OAuth Client ID Metadata Document: client IDs that are URLs
- RFC 6750: Bearer Token Usage

The OAuth flow built on them applies to HTTP-based transports, and authorization is optional for MCP servers.